**How a stateful MCP tool signals that it needs more information**

A Model Context Protocol (MCP) server may be partway through a long-running tool call when it finds that it cannot finish without more data from the client. MCP Tasks already had a way to express that condition, so the persistent tool workflow of the Multi Round-Trip Requests proposal reuses it: the server puts the task into the status `input_required`. That proposal is SEP-2322, dated 2026-02-03 and marked Final. Implementers should read it as a record of the design at the time of acceptance and follow the current MCP specification wherever the protocol has changed since.